**Q: We're on Claude Platform on AWS. Do I still POST to api.anthropic.com to add an OpenTelemetry destination?**

No. Claude Platform on AWS uses a regional host in place of `api.anthropic.com`. To create a telemetry destination (an OTLP/HTTP endpoint that receives your organization's exported spans), POST to:

```
https://aws-external-anthropic.$AWS_REGION.api.aws/v1/organizations/telemetry_destinations
```

`$AWS_REGION` stands for your AWS region and becomes part of the hostname. The path, `/v1/organizations/telemetry_destinations`, matches the one on the Claude API, and the JSON body with `endpoint_url` and `workspaces` is the same too. Authentication changes along with the host: the AWS request is signed with AWS SigV4 rather than carrying an Anthropic API key, and the reference request also sends an `anthropic-workspace-id` header.